An operations engineer at an online grocer is scripting credential rotation for inventory agents. She has to work out how the script authenticates and where it connects, since her laptop uses a tunnel while the team's build machine reaches the server directly.

The key commands of `cma-server-admin`, the admin CLI for self-hosted Claude Managed Agents, take the server API key. It is held in `ANTHROPIC_API_KEY` and piped in with `-key-file -`. The `-base-url` flag names the server:

```bash
echo "$ANTHROPIC_API_KEY" | ./cma-server-admin mint-key \
  -base-url http://127.0.0.1:8400 -env env_01595EKxaaTTGwwY3kyXdtbs -key-file -
```

On the laptop, `http://127.0.0.1:8400` works while a port-forward keeps running in another terminal. On the build machine, she passes the server's other address as `-base-url` and needs no port-forward. The `list-keys` and `revoke-key` commands use the same two flags.